**Error codes of the Invites resource (Claude API)**

The organization Invites resource of the Claude API documents four error codes, and every one of them comes with HTTP status 400. Two concern an email address that is already known to the organization, as a member or through a pending invite. The other two concern the domain of the email address.

```
already_member
cannot_invite_emails_with_unverified_domains
email_domain_not_allowed
invite_already_exists
```